**Compaction call returned HTTP 200, but `content` is empty and my code crashed. Bug?**

That is expected behavior. On-demand compaction on the Claude API (beta `compact-2026-09-04`) yields a summary only if the summarization call finishes normally, with text and without a tool call. Otherwise you get a 200 with empty `content` and the `stop_reason` the call ended on. Test `stop_reason` before reaching for the block, as in this Python check on the compaction response `summary`:

```python
if summary.stop_reason == "compaction":
    history = [{"role": "assistant", "content": summary.content}]
```

The unsuccessful call is still billed and appears in `usage.iterations`, showing zero usage if no call could be made. Whatever the cause, you can keep your existing history, continue without a summary and compact later.